While reviewing the Zoom plugin for Claude before her team adopts it, Hana, a developer tools engineer, wants to know what input the product-selection skill expects and how its file describes calling it.

The skill is plan-zoom-product, and its SKILL.md file answers in two places. The Usage section shows this form:

```text
/plan-zoom-product $ARGUMENTS
```

The frontmatter, the metadata block at the top of the file, includes these lines:

```yaml
name: plan-zoom-product
argument-hint: "<product idea, app type, or integration goal>"
user-invocable: false
```

The argument hint tells Hana what the arguments should be: a product idea, an app type or an integration goal. She should also note that both details are present together. The body documents a slash-style usage, while the frontmatter of the same file sets `user-invocable: false`.